# Memo: TypeScript or Go for our self-hosted agent fleet

**To:** platform team
**Subject:** SDK language for Claude Managed Agents on our self-hosted environment

We plan to start one container per session, and some sessions will attach memory stores, the files that an agent reads and writes as memory. The shortlist was TypeScript, Go and Ruby.

**Ruby is out for the worker.** On a self-hosted environment, a store is downloaded as a working copy and synced by the SDK worker, whereas cloud sessions get a live FUSE mount from Anthropic. Only the Python, TypeScript and Go workers do the download and sync. The Ruby, C#, Java, PHP and Rust SDKs do not mount stores, and the `ant` CLI worker does not either.

**Session creation is not a deciding factor.** The attachment matches what a cloud session uses: a `resources` entry with `"type": "memory_store"`, a `memory_store_id` and an `access` value, limited to 8 stores per session.

**Both remaining languages have a mid-level poller** for claiming work items in the orchestrator.

TypeScript imports a class from `@anthropic-ai/sdk/helpers/beta/environments`:

```typescript
new WorkPoller({ client, environmentId, environmentKey, autoStop: false })
```

Go calls a constructor and then works through items with `poller.Next()`, `poller.Current()` and `poller.Err()`:

```go
environments.NewWorkPoller(ctx, client, environments.WorkPollerOptions{
    EnvironmentID:  environmentID,
    EnvironmentKey: environmentKey,
    AutoStop:       param.NewOpt(false),
})
```

Automatic stopping is disabled in both snippets because our containers will own the stop call.

**Inside the container,** the entrypoint for memory-backed sessions is `handleItem()` in TypeScript or `HandleItem()` in Go.

**Platform limit.** The plan would not carry over to Claude Platform on AWS or Claude Models on Google Cloud (Anthropic managed), where self-hosted memory stores are unavailable.

**Recommendation.** Either language meets the requirements, so the owning team can use the one it already maintains.